**A model card for a model that is rarely chosen**

QuickDesign is a service for generating AI images and videos, and its command-line interface lets a person or a Claude Code agent drive it from a terminal. The QuickDesign skill in the anthropics/claude-plugins-community GitHub repository includes a model card for Seedance 2.0 Image-to-Video, which goes by the slug `seedance-2.0-i2v` and the short name i2v. The card's metadata opens this way:

```yaml
slug: seedance-2.0-i2v
category: video_generate
provider: fal | kie
status: niche
```

These fields place the model in the `video_generate` category, name fal or kie as its provider, and mark its status as "niche". The card's description calls i2v almost never the right pick for UGC (user-generated content) video.

The defaults come from a sibling model. The skill treats `seedance-2.0-r2v`, Seedance 2.0 reference-to-video or R2V, as the universal default for everything UGC. The i2v card was written for a narrower purpose: it lets the agent recognize the rare occasions when i2v is the right call and document why.

Those occasions number exactly two. In the first, the user has named the model explicitly, for example by saying "use i2v". In the second, `seedance-2.0-r2v` is unavailable or inactive in the model registry, a condition that Claude checks by running `quickdesign video models`. The skill tells Claude to use `seedance-2.0-i2v` only when one of these two cases holds.